**Q: Who decides how long Claude reasons before answering, me or the model? I've seen tutorials claim both.**

Both claims can be true, because they describe two different thinking modes on different Claude models.

With adaptive thinking, the model decides how much to think, and you steer that decision through the effort parameter. Claude Opus 5.5, Claude Opus 5.6, Claude Sonnet 5.6, and Claude Fable 5.2 have adaptive thinking always on.

Extended thinking is the name for the manual mode on earlier Claude models, the one configured with `budget_tokens`. A tutorial that has you pick a `budget_tokens` number is describing that earlier mode.

For Claude Opus 5.5 specifically, effort is the control for thinking depth, and it defaults to `medium` on the Claude API.